A plant set up with Claude for Manufacturing ends up with a stored profile that other skills read and a readable page of that profile. Both follow the format and field names laid down in the file `reference/config-profile.md`. The order is fixed too: display the complete Plant context profile, save it only on approval, then render the config profile page. These instructions to Claude make up Step 11 of the plugin's `onboarding` skill, published in anthropics/claude-plugins-official.